**Q: Claude asked to replace "Status: open" in a memory file, and that phrase is on lines 4 and 9. I just change the first one, yes?**

Change neither. For the Claude API memory tool (`memory_20250818`), a `str_replace` handler should leave the file untouched when `old_str` is ambiguous and tell Claude which lines matched:

```text
No replacement was performed. Multiple occurrences of old_str `{old_str}` in lines: {line_numbers}. Please ensure it is unique
```

In your case `{line_numbers}` covers lines 4 and 9. The opposite problem, where the text never appears exactly as given, has its own message:

```text
No replacement was performed, old_str `{old_str}` did not appear verbatim in {path}.
```

Return either one in the tool result's `content` with `is_error` set to `true`. Both wordings are recommendations that your application may adapt.